A large engineering firm uses a document-review product built on Claude, and the firm already has its own Claude organization. Its purchasing team asks whether the usage could be charged there. The vendor's current workaround is tallying calls per customer and adding a line to the monthly invoice.

Linked billing is the Claude Platform feature for this: it bills a user profile's requests to that end customer's own Claude organization.

It builds on user profiles, which identify each end customer to Anthropic. The vendor creates one profile for the firm with `POST /v1/user_profiles`, stores the `uprof_` ID that comes back, and sends it in the `anthropic-user-profile-id` header on every request made for anyone at the firm. A request with no ID isn't attributed to any end customer, so consistent sending matters.